Credentials in Claude for Foundation Models depend on the stage of the project. This beta Swift package, which connects Claude to Apple's Foundation Models framework, has two options for a shipping app: App Attest, or a proxy that runs on your own back end. App Attest doesn't work in the Simulator. To develop without it, use a Developer API key that is scoped to one workspace and comes from the Claude Console at `https://platform.claude.com/`.